**Raw HTTP, no SDK. Does multiagent orchestration in Claude Managed Agents have its own beta flag, separate from the one for Managed Agents?**

The required beta header for multiagent orchestration is `managed-agents-2026-04-01`. Send that value with requests that use the feature, in which one agent coordinates with other agents inside a single session.

Beta headers give access to experimental features and new model capabilities before they become part of the standard API. Multiagent orchestration has beta status on every model, so switching the agent to a different model doesn't lift the header requirement. Take care not to confuse the header with `multiagent_20261001`. That string is a value for `type` in the agent's `multiagent` block, and it doesn't replace the header.